**My app works in steps: Claude cleans a dataset in one call and plots it in the next. How do I point call two at the same sandbox?**

Send the container ID back. When Claude runs code with the code execution tool, the response carries a top-level `container` object holding an `id` and an `expires_at` timestamp. Put that `id` in the top-level `container` parameter of the next request. Python SDK, where `first` is the earlier response:

```python
second = client.messages.create(
    model="claude-opus-5-6",
    max_tokens=4096,
    container=first.container.id,
    messages=[{"role": "user", "content": "Plot /tmp/cleaned.csv"}],
    tools=[{"type": "code_execution_20250825", "name": "code_execution"}],
)
```

Without the parameter, each request starts in a new container. An expired container can't be reused: the request returns an error, and you resend it without `container` to get a new one.